# Adding versus removing a telemetry destination workspace: a comparison

The Claude API offers three beta organization operations for a telemetry destination's workspace list, meaning the list of workspaces kept for that destination. They are named List Telemetry Destination Workspaces, Add a Telemetry Destination Workspace, and Remove a Telemetry Destination Workspace. The last two are easy to confuse in code, because they share an identical path and differ in the HTTP method.

| | Add a Telemetry Destination Workspace | Remove a Telemetry Destination Workspace |
|---|---|---|
| Method | POST | DELETE |
| Path parameters | `destination_id`, `workspace_id` | `destination_id`, `workspace_id` |
| Effect | One workspace joins the destination's workspace list | One workspace leaves the destination's workspace list |

Written out in full, the two requests are these:

```
POST /v1/organizations/telemetry_destinations/{destination_id}/workspaces/{workspace_id}
DELETE /v1/organizations/telemetry_destinations/{destination_id}/workspaces/{workspace_id}
```

In both lines, `destination_id` picks out the telemetry destination whose list changes, and `workspace_id` picks out the workspace concerned. Since the URL is the same in each case, a developer reviewing a script has to read the method to know whether a workspace is being put on the list or taken off it.

Choosing between them is a matter of direction. A workspace that should appear on a destination's list calls for the POST request. A workspace that should no longer appear there calls for the DELETE request. Each operation handles one workspace, so changing several entries means sending one request for each. When the goal is only to view the list, neither applies, and the third operation in the group, List Telemetry Destination Workspaces, is the one to use.